`prev_page` points one page back in a Claude Managed Agents (beta) list, but it is returned only where backward pagination is supported, which is currently `GET /v1/sessions` alone. On that endpoint the value is a cursor for the previous page, or `null` when the response is already the first page. Endpoints without backward pagination do not send `prev_page` as `null`; they omit the field from the response. A first page of sessions includes:

```json
{ "prev_page": null, "next_page": "<cursor>" }
```